**Q: Leaving my job next month. We're on Claude Enterprise and member exports are enabled. What will my export actually give me?**

As a member of a Claude Team or Enterprise organization, you get your own chats plus links to the artifacts you own. The contents of files you uploaded aren't included, and there is no separate folder for Claude Meetings (beta) yet. Your departure matters for the artifacts: they appear only as links, and after you leave the organization you may not be able to open them.